**Socket path for the Idira SWA Agent when fetching tokens in code for the Claude API? K8s and VMs.**

The path depends on the platform. This applies when you use a token provider, a function that fetches the JWT-SVID identity token from the Secure Workload Access (SWA) Agent and hands it to the Anthropic SDK for Workload Identity Federation.

In Kubernetes, add a `hostPath` volume for `/tmp/swa-agent/public` and mount it at that same path inside the application container. Then tell the SPIFFE client library where the socket is:

```bash
export SPIFFE_ENDPOINT_SOCKET="unix:///tmp/swa-agent/public/api.sock"
```

VMs and bare-metal hosts use a different location:

```bash
export SPIFFE_ENDPOINT_SOCKET="unix:///run/swa-agent/api.sock"
```

Restrict access to the socket on either platform, since a process able to fetch your workload's JWT-SVID can call the Claude API as that workload.